**Seeing the state of the compliance API after a settings change**

Changes to an organization's own compliance API settings are themselves recorded in the Claude API's feed at `GET /v1/compliance/activities`. Such a record reports the state that results from the change: `compliance_api_enabled` covers the compliance API, and `compliance_api_logging_enabled` covers compliance activity logging. Either value can be a boolean, null, or absent. The record is an `OrgComplianceAPISettingsUpdated` object with the type `org_compliance_api_settings_updated`, shown here in part:

```json
{
  "type": "org_compliance_api_settings_updated",
  "compliance_api_enabled": true,
  "compliance_api_logging_enabled": true
}
```